# Four mistakes that ppt-template-creator warns against

The financial-analysis vertical plugin in Anthropic's anthropics/financial-services repository contains `ppt-template-creator`. Its instructions, and the SKILL.md template it fills in for each generated skill, set rules that rule out four errors.

**Mistake: using it to make a deck.** The skill produces self-contained, reusable PowerPoint template skills from a template the user provides, and it is to be used only when a reusable skill is what the user wants. A request for an actual presentation belongs to the `pptx` skill.

**Mistake: starting content where the subtitle ends.** Many templates reserve the space under the subtitle for a visual border or line. The fix is to check Layout 2 or a similar content layout that has an OBJECT placeholder, take that placeholder's `y` position as the content start, and place nothing in the gap. In the skill's own illustration, a subtitle ends at y=1.38" and the OBJECT placeholder begins at y=1.90", leaving 0.52" empty.

**Mistake: building on top of the template's existing slides.** The generated SKILL.md says to load `assets/template.pptx`, delete all existing slides first, and then add slides from layouts:

```python
while len(prs.slides) > 0:
    rId = prs.slides._sldIdLst[0].rId
    prs.part.drop_rel(rId)
    del prs.slides._sldIdLst[0]

slide = prs.slides.add_slide(prs.slide_layouts[LAYOUT_IDX])
```

Here `prs` is the loaded python-pptx `Presentation`, and `LAYOUT_IDX` is the index of the chosen layout.

**Mistake: typing bullet characters into the text.** The generated SKILL.md tells its reader to leave them out when filling slide content, because formatting is handled by the slide master.